**Responding on the last day of a Safety Case deadline**

*Q: Our reviewer wrote the response file late on day 7. Since Anthropic only scans the bucket periodically, I assume we've missed the deadline if the scan happens on day 8?*

No, the response still counts. Enterprise Frontier Safeguards (beta) gives your team 7 calendar days to respond to a Safety Case, which is Anthropic's request to investigate a set of messages. The time that matters is when you write the file to `review-responses/` in your Case bucket. Anthropic may read it after the window ends without that affecting you.

The condition is that the file must be valid. Anthropic won't notify you about an invalid one, so check a last-day response carefully against the validity rules, including its path, required fields and encoding.